# Comparison: Three Missing Engineering Inputs in quote-build

The quote-build skill of the Claude for Manufacturing plugin handles missing engineering data in different ways. Some gaps change where machine hours come from, while a missing drawing changes what kind of document the customer receives. Hours are drawn from a ladder whose rungs are current routing, closed-job actuals, the confirmed design (rung 3) and first principles (rung 4). The internal sheet is the estimator's cost-basis record, kept apart from the customer document.

| Missing input | Effect | What is disclosed |
|---|---|---|
| Routings and actuals | The ladder starts at rung 3, or at rung 4 if no confirmed geometry estimate exists | Both missing tabs are named |
| Autodesk Fusion or its Manufacturing workspace | Only the feature path is used, not the CAM path | The internal sheet says so, and no toolpath check is claimed |
| A drawing (path A, text specs only) | The result is a ROM, never a firm quote | ROM on the internal sheet, a budgetary estimate on the customer document |

The Fusion row has a companion case. When the plant's own cutting data is missing, the CAM path still runs, but on library feeds tagged `fusion_default` and placed at rung 4. The feature path cannot time a cut, which puts that operation at rung 4 too.

The drawing row is the strictest. The customer's budgetary estimate says nothing about method, and an override does not turn a path A ROM into a firm quote. The details are in the skill's `reference/hours-ladder.md` file under *Path A*.